**Glossary: five advisor terms in Claude Managed Agents**

These terms apply to Claude Managed Agents, a beta feature (header `managed-agents-2026-04-01`). Advisor models are not available on Amazon Bedrock.

**Advisor.** A model that the session's primary thread can consult in the middle of a turn while the agent does the work itself. Typical uses are planning an approach, getting past an obstacle, and reviewing work before finishing.

**`advisor` setting.** The entry in the agent's `multiagent` block that turns the advisor on. Its default is disabled. The enabled form has two fields and no others:

```json
{ "type": "enabled", "model": "claude-opus-5-6" }
```

**`anthropic.advisor`.** The reserved name that marks a consultation on the event stream. Thread lifecycle events carry it in `agent_name` (`agentName` in Java and PHP, `AgentName` in C# and Go). The `agent.thread_message_received` event that delivers the advice carries it in `from_agent_name` (`fromAgentName` in Java and PHP, `FromAgentName` in C# and Go). Searching for `agent.tool_use` finds nothing, because a consultation emits no such event.

**Consultation input.** What the advisor receives. The platform composes it, and the agent doesn't send it, which is why the session's stream has no `agent.thread_message_sent` event for a consultation. Listing the advisor thread's own events does show an `agent.thread_message_sent` event, and that one contains the advice.

**Redacted result.** The placeholder `[{"type": "redacted"}]`, which a client sees in place of advice text when the advisor model's policy is to redact. `claude-opus-5-6` behaves this way on every client surface, while the agent reads the complete advice server-side. Claude Opus 4.8 is an example of an advisor that returns plaintext, so its advice is readable on the stream. Some agent models pair only with redacted-result advisors. The advisor's thinking is never surfaced under either policy.